**Briefing: how BlackLine describes data, agents and human oversight**

BlackLine Systems, an agentic finance and accounting platform powered by Claude, lists five capabilities on the Claude Marketplace. Two concern specific cycles, the financial close and invoice-to-cash. This briefing covers the other three, which concern data, coordination and governance. Each statement is BlackLine's claim as given in that listing.

**Data.** Financial information sits in ERPs, which are enterprise resource planning systems, and in other applications and systems. BlackLine says that it connects this information in order to establish "a consistent foundation for AI-powered financial operations."

**Coordination.** Three things are coordinated in BlackLine's workflows: AI agents, people and processes. The setting is complex financial operations. The listing attaches two outcomes to this orchestration, namely that manual effort goes down and that finance teams remain in control.

**Governance.** For AI-driven activities, BlackLine says that teams can maintain visibility, oversight and control. The means are built-in governance and human-in-the-loop processes, in which people stay involved in work that AI performs. According to the listing, these support trust and accountability.

**A shared theme.** People appear in both the coordination and governance descriptions. In the first, they are coordinated together with AI agents and processes. In the second, they take part through human-in-the-loop processes. The word "control" is used in both descriptions as something that the team retains.